A technical writer, Owen, checks each week whether his team's docs still match the code. His colleague runs a similar recurring pass over outdated dependencies. Both want a reviewer that recalls last week's results, and their team already has a build machine where they prefer to run scheduled jobs themselves.

Their case matches the Claude Cookbook recipe for a scheduled repository reviewer, built on the Claude Agent SDK in Python. The recipe fits a recurring review that remembers its previous pass, and a docs-freshness sweep and a dependency audit are both examples of that. The work is divided: Owen's team runs the scheduler and the review environment, and Claude Code provides the read tools, the permission rules and the resumable sessions. A team that wants no scheduler or infrastructure of its own may be better served by Claude Code routines or Managed Agents.